**The `fallbacks` parameter (beta) is opt-in**

`fallbacks` is a beta parameter of the Claude Messages API that names a model to take over after a policy decline, such as one from the safety classifiers on Claude Fable 5.2. When it is present, the API re-runs the same request on the fallback model inside the same call. The feature is opt-in: without the parameter, a declined request simply stops. On `claude-fable-5-2`, include `fallbacks` and its header, `anthropic-beta: server-side-fallback-2026-07-01`, by default.